**Which MCP Inspector client skips the `memory` fallback?**

In a container with no keychain and no volume on the secrets directory, MCP Inspector clients normally fall back to the session-only `memory` secret store. One client is an exception because its daemon and its individual commands are different processes. It takes the file store wherever the `memory` fallback would otherwise apply. That client is `mcpdo`, the experimental connection client that ships in the same package as the `mcp-inspector` launcher.